During a code review, a tech lead notices that a junior colleague's FHIR search offers a way back even on the opening batch of results, pointing at a negative position. She wants a clear rule for when each navigation link appears.

The fhir-developer skill in Anthropic's Claude for Healthcare plugin has a Python example in its pagination reference that shows one. With `_offset` as the 0-based starting index and `_count` as the page size, it always adds a `self` link. It adds `previous` only when `_offset > 0`, and `max(0, _offset - _count)` keeps that offset from going below zero. It adds `next` only when more results exist (`has_more`), at offset `_offset + _count`:

```python
links = [
    {"relation": "self", "url": f"{base_url}?{params}&_offset={_offset}"}
]

if _offset > 0:
    prev_offset = max(0, _offset - _count)
    links.append({"relation": "previous", "url": f"{base_url}?{params}&_offset={prev_offset}"})

if has_more:
    links.append({"relation": "next", "url": f"{base_url}?{params}&_offset={_offset + _count}"})
```